**Change request template: deleting a channel's Claude Tag data**

Requesters fill in this form before an administrator calls Remove Slack Channel in the Claude Tag API (beta, Claude Enterprise organizations only). The guidance under each field explains why it is asked.

**1. Channel ID.** Give the `slch_` ID. The endpoint deletes what Claude Tag holds for that channel, including settings, sessions and memory. It is the same removal an organization owner performs in claude.ai. Nothing happens on the Slack side: the channel and its messages are not deleted, archived or changed.

**2. Reason.** Removal suits a retired channel that used Claude, or one whose sessions or memory nobody needs anymore. If the goal is to clear settings while sessions and memory survive, withdraw this request and ask for a channel reset. Removal is permanent.

**3. Reviewed in claude.ai by (name, date).** API output is not a complete inventory. The channel's own lists of plugins, skills and channel managers do not appear in the API, yet removal deletes them. Opening the channel in claude.ai beforehand shows what will be lost.

**4. Work in progress.** List any sessions still running. They are deleted together with finished sessions and their transcripts. Note the channel's routines, meaning its scheduled tasks, and the artifacts published from it, because those go too, along with the memory Claude keeps about the channel between sessions.

**5. Transcripts exported (yes / none needed).** Export must happen before the delete request. Record the channel's agent ID here, since exported transcripts name the channel by that ID.